The `write:project_tags` scope is what an organization-level Admin API key needs in order to call Add Project Tag Value, the Claude Admin API endpoint at `POST /v1/organizations/apps/project_tag_keys/{project_tag_key_id}/values` that adds a value to a tag key's list. That kind of key, with that scope, is the credential the endpoint accepts. Project tags in the Admin API are in beta and are offered to eligible Claude Enterprise organizations.